**Swapping the console exporter for OTLP breaks a Node app**

A music-playlist generator built on the Anthropic TypeScript SDK printed its OpenTelemetry spans to the console without trouble. Once the developer imported `@opentelemetry/exporter-trace-otlp-http` to ship them to an observability platform, the import failed with "Named export 'SeverityNumber' not found".

This is a version conflict. Starting with version 0.300.0, that exporter requires a newer `@opentelemetry/api` than `@opentelemetry/sdk-trace-node` permits. There are two ways out.

Keep `@opentelemetry/sdk-trace-node` and install an older exporter:

```bash
npm install @opentelemetry/exporter-trace-otlp-http@"<0.300"
```

Or use the latest exporter by replacing `@opentelemetry/sdk-trace-node` with these packages, then registering the tracer provider with them before the first Claude call:

```bash
npm install @opentelemetry/api @opentelemetry/sdk-trace @opentelemetry/context-async-hooks @opentelemetry/core
```